**Q: I've read the part of Anthropic's life sciences guide about privacy laws, but what practical safeguards does it recommend for patient data in clinical research?**

For AI that touches patient data in clinical trials or real-world evidence, Anthropic's Enterprise AI Transformation Guide for Life Sciences recommends putting four things in place: appropriate agreements with vendors who access protected data, encryption both in transit and at rest, role-based access, and breach-notification procedures. Beyond those measures, the guide says patient data minimization and purpose limitation should be treated as design principles, not afterthoughts. It gives this advice because privacy frameworks such as GDPR in Europe and HIPAA in the United States may apply.